**Before a vendor review leaves the legal team**

Counterparty redlines and stakeholder summaries are examples of external delivery, and the work-product header has to come off before either goes out. The full review memo is handled more tightly: it takes on the privileged or confidential status of the agreement it analyses, so it circulates only inside the privilege circle and is marked and kept with other privileged materials. These rules are part of the memo-assembly instructions that Claude follows in the `vendor-agreement-review` skill of Anthropic's claude-for-legal repository.